Tomás operates an MCP server that POSTs repository pushes to callback URLs. Some clients crash and never come back, so he is sketching a nightly script to find and delete their leftover registrations. Under the MCP Events extension (SEP-3415, created 2026-10-05, status Final), most of that script is unnecessary. A webhook subscription lives under a TTL, a time limit that the client keeps refreshing. A crashed client stops refreshing, the TTL expires, and the orphaned subscription is cleaned up, with no server-side listing needed.

One case remains his job. A no-expiry subscription has no TTL to run out, so the server that granted it is responsible for removing it through failure-based collection. By granting no-expiry subscriptions at all, Tomás's server accepts that cleanup duty.